**Worked example: one conversation, three requests, two Claude models**

A research assistant built on the Claude API stores a single message history. Each assistant turn goes into it exactly as the API returned it, thinking blocks included. Both models it uses, Claude Fable 5.1 and Claude Opus 5.5, have preserved thinking, the feature that determines which earlier thinking blocks Claude can build on. Blocks a model can use stay in context and are billed as input.

*Request on `claude-fable-5-1`.* The history holds message 1 with thinking 1, followed by message 2. Claude Fable 5.1 reads thinking 1 and produces thinking 2.

*Request on `claude-opus-5-5`.* The code changes the model ID, appends message 3 and sends everything. It strips no thinking and opens no second history for the new model. Claude Opus 5.5 can't read blocks from Claude Fable 5.1, so the API drops thinking 1 and thinking 2 for this request only. No error occurs, the two blocks aren't billed, and Claude Opus 5.5 answers without that reasoning, writing thinking 3.

*Request on `claude-fable-5-1` again.* Message 4 is appended. Claude Fable 5.1 reads thinking 1 and thinking 2 once more, reads thinking 3 from Claude Opus 5.5 as well, and writes thinking 4.

The third request recovers the early reasoning because the API never alters the messages it receives, and dropping a block isn't treated as a change to the conversation. Blocks from both models therefore remain valid. Had the code deleted thinking 1 and thinking 2 before the second request, that reasoning would have been lost permanently; removal by the application is the only way a model switch causes a permanent loss.